**Threat model's done. Can I go straight into a scan in the same Claude Code session?**

Enter `/clear` first. Once Claude finishes `/claude-security:threat-model`, you should clear before running any other command of the Claude Security plugin, whether that's a scan, a triage, or an attack surface analysis. The order in Claude Code is:

```text
/claude-security:threat-model
/clear
/claude-security scan this repository, and read .claude-security/threat-model.md first
```

Wait until Claude has finished before the `/clear` step. That means after you've checked and saved the draft as `.claude-security/threat-model.md` and, if a scan report exists, decided on `CLAUDE-SECURITY-PRECONDITIONS.md`. The last line names the saved file so that the scan is sure to read it.